Tenant usage keys, a beta feature, were added to Claude for Government in release 2026.12.16.1. With such a key, a script could read usage and estimated cost across the organizations in a tenant through the Analytics API, either as one total or by organization. The keys required the new **Tenant usage keys** setting, which was off by default.